Hana's observability team is moving its trace collector to a new server. She has to point the organization's Claude spans at the new address, and the collector expects an access token in a request header.

She uses the `endpoint_url` body parameter of the Claude API's Update a Telemetry Destination endpoint, `POST /v1/organizations/telemetry_destinations/{destination_id}`. It sets the new base URL of the destination's OTLP/HTTP endpoint, up to 2048 characters, under the same rules as on create.

Changing the hostname or port first removes every registered header, so Hana sends the headers for the new endpoint in the same request:

```json
{
  "endpoint_url": "https://otel-new.example.com",
  "headers": {"x-collector-token": "NEW_TOKEN"}
}
```

A change of the path alone keeps the headers. If the destination has a `traces.endpoint_url`, a hostname or port change must also set that field to a URL with the new hostname and port, or to `null`.